Some launches call for a full legal review memo instead of an entry in the weekly radar. In Anthropic's Launch Radar template (anthropics/claude-for-legal), that longer memo is not written inline by the orchestrator. The work passes to the `launch-review` skill in a fresh session, and `scripts/orchestrate.py` routes it there. The mechanism by which the orchestrator asks for this transfer is called a `handoff_request`.